**If a workflow fans out across hundreds of documents, does my session's spending cap still apply to all those model calls?**

It does. In Claude Managed Agents (beta), an agent can start a dynamic workflow run, which spreads work with many pieces across threads. Every model request the run makes counts toward the usage and budget of the session that owns it. Once the session reaches its budget, all open runs pause. They stay open, so reaching the cap doesn't close them. Each run that wasn't already idle sends a `workflow_run.status_idle` event at that point, and a run that was idle beforehand doesn't get one. Don't leave runs paused for long, because a pause might not stop a run's lifetime from passing, and the run can then end with `timeout_error`.